**Q: My understanding is that since Claude Code 2.1.290, a cloud session no longer stays asleep when a container restart loses a pending `/loop` wakeup. Did that fix carry into 2.1.293?**

It did not. Claude Code 2.1.293 reverted the 2.1.290 fix for cloud sessions staying asleep after a container restart lost a pending `/loop` wakeup or scheduled task. After the revert, Claude was no longer told, and the session stayed asleep.

Version 2.1.293 rolled back one other change as well. In 2.1.281, the auto mode denial message had been changed to tell Claude that a denial covers the outcome, not only the exact command. That message change was also reverted.